**Gathering document text from every block that can carry it**

A document that Claude knows only by its file path contributes nothing to an Inference hooks transcript except what tools return from it. More generally, document wording reaches a Claude Enterprise organization's AI security server through three block types, `text`, `tool_result`, and `attachment`, and this Python function reads each:

```python
def scannable_text(block):
    if block["type"] == "text":
        return block["text"]
    if block["type"] == "tool_result":
        return block["content"]
    if block["type"] == "attachment":
        return block.get("text") or ""
    return ""
```